Video SDK events are what an Android app built on Zoom's Video SDK binds to its UI state. The Zoom plugin for Claude names them in its Android Video SDK skill: users joining, users leaving, and changes to video, audio and share. Binding them is the third of four steps in the skill's primary implementation path, coming after the app has initialized the SDK and joined a session by `sessionName` and token.